A security architect named Hana is setting up workload identity federation for her team's Claude API organization. She needs to register a new issuer, and first she wants to see which ones colleagues have already registered so she doesn't duplicate their work.

Both steps use one path in the Claude API, and the HTTP method decides the action:

```
GET  /v1/organizations/federation_issuers
POST /v1/organizations/federation_issuers
```

The `GET` request is List Federation Issuers, which is the check Hana wants first. The `POST` request is Create Federation Issuer, for adding her new one.

Neither call will take an Admin API key. Hana must authenticate with an OAuth access token holding the `org:admin` scope, which she can get by running `ant auth login --scope org:admin` or by way of a workload identity federation rule.